**Keeping a single Claude Code reminder from firing early**

To stop a one-time prompt in a Claude Code session from arriving ahead of schedule, avoid the hour and half-hour marks and pick another minute, as in `3 9 * * *`. Anything set to fire once at `:00` or `:30` may start as much as 90 seconds before that time. This early start is the form that jitter, Claude Code's timing offset for session-scoped scheduled tasks, takes for one-shot tasks.